The `<case>.txt` capture in the Anthropic SDK shared accumulator fixtures, a raw HTTP streaming response, is replayed by tests through a mock transport. The tests then consume it via the SDK's real streaming entrypoint. As a result the whole path is exercised: HTTP, SSE decoding, the stream wrapper, response headers, and accumulation, the step that folds stream events into the final message.